`max_tokens` on Claude Sonnet 5.5 covers both the model's thinking and its reply. Thinking counts toward the limit even when the thinking content isn't returned to the caller, so a value sized for a request without thinking can cut the reply off. For agentic coding, set the field to the model's maximum of 128,000 and stream the response:

```json
{"max_tokens": 128000}
```